**Self-check quiz: reading Linked billing fields**

These questions concern Linked billing in Claude Platform OAuth, a Beta Service that lets an app bill requests to a customer's Claude organization. Each customer has a user profile in your organization. Cost questions refer to the cost endpoint of the Usage and Cost Analytics API.

1. A customer paid for a request. What are `amount` and `list_amount`?
2. You paid for a request. What are they now?
3. Which filter returns only customer-paid requests?
4. A row shows `amount` 0 and `list_amount` above 0. Who paid?
5. With results grouped by `user_profile_id`, where does code execution container time appear?
6. A status check returns `connection_status: null`. Is the customer unlinked?
7. `last_revoked_reason.type`, the reason a connection ended, holds a value your code doesn't know. How do you classify it?

**Answers**

1. `amount` is 0, and `list_amount` is the request's list price.
2. `amount` is its cost, measured the same way as **Your spend** in the Claude Console. `list_amount` is still the list price.
3. None exists. The API offers neither a filter nor a field that names the payer.
4. Usually the customer, for everything in the row. The word "usually" matters, so treat this as an inference.
5. In the row whose `user_profile_id` is null. Container time is metered outside requests, and such usage shares that row with usage that named no profile.
6. You can't say. Treat `null` as unknown, and do the same for a `connection_status` with an unrecognized `type`.
7. As `other`.